Synthetic test records for a warehouse simulator come out of Claude Opus 4.6 in pieces. Each response hits the output ceiling, so the developer requests the data in chunks and glues the fragments together, then fixes the broken seams. The job runs unattended, and she would prefer one long response per dataset.

A change on March 30, 2026, fit this case. Anthropic raised the cap on `max_tokens`, the parameter that limits output length, to 300k on the Message Batches API for Claude Opus 4.6 and Claude Sonnet 4.6. It was aimed at longer single-turn outputs for long-form content, structured data, and large code generation tasks.

She needed three things together: a request sent through the Message Batches API, one of those two models, and the beta header `output-300k-2026-03-24`. With those in place, she could set a higher `max_tokens`, up to the 300k cap.